The `type` field on each content block is how code should find the answer in a Claude Fable 5.2 Messages API response. `thinking` blocks can precede `text` blocks, so `content[0].text`, which code written for Claude Opus 4.8 may read, is unreliable. In Python, with `content` as the response's list of blocks:

```python
texts = [block.text for block in content if block.type == "text"]
```

Filtering is for reading only. In a tool-use loop, every `thinking` block, empty ones included, goes back unchanged with the tool results.